Imagine that a user named Alice leaves a product built on Claude Managed Agents, and her vault holds several credentials for third-party services. The developer wants her tokens gone but still wants a record that those credentials existed. One request to the beta vaults API covers both goals, because it reaches every credential in the vault, purges the secrets, and retains the records for auditing. That request is `POST /v1/vaults/{id}/archive`, sent with the ID of Alice's vault.